**Claude Desktop app: its role in Claude Cowork**

The Claude Desktop app for macOS or Windows is the link between a Claude Cowork session and the user's computer. Cowork sessions run in the cloud, so local file access, browser use, and computer use all depend on the app being open and connected. A session itself keeps running when the desktop app is closed or the computer is asleep. If the task involves local files, the user's browser, or the computer, however, the app has to stay open so Claude can reach them.